**Q: What will I be able to do after Claude Academy's course on building an MCP server? Does it stop once the code is written?**

It goes further than writing code. The course at academy.claude.com/courses/build-an-mcp-server leaves you knowing three things: how to write MCP tools, how to test those tools, and how to host your MCP server so that other people can use it. An MCP (Model Context Protocol) server connects Claude to an API you have access to, and the course teaches these skills for an existing API. If your goal is a server your colleagues can use as well, the hosting material is the part that addresses it.